**Timeline: the Builder stage at Code with Claude, up to the Japan, India, Australia conversation**

The Code with Claude schedule that included "Same model, three different worlds: Japan, India, Australia" placed these items on or around the Builder stage.

- **08:30 to 09:30.** Check-in and breakfast.
- **09:30 to 09:45.** Boris Cherny of Anthropic was listed for the community general session on the Founder stage.
- **10:00 to 10:30.** Jason Tangen of the University of Queensland was scheduled on the Builder stage with "What happens when domain experts can finally build".
- **11:30 to 12:00.** Yuta Hayashi of Determinant, Inc. was scheduled on the Builder stage with "How to integrate Claude into your daily life", presented in Japanese.
- **11:45 to 13:30.** Lunch, whose last fifteen minutes overlapped the start of the regional conversation.
- **13:15 to 13:45.** "Same model, three different worlds: Japan, India, Australia" took the Builder stage slot. Anthropic announced it as a bilingual conversation in Japanese and English, with its Head of Community as moderator.

Hayashi's name appeared a second time in that half hour, alongside Sumeet Doshi of HaemoLink, Rye Smith of Spruik Co. and Jason Bigman of Anthropic. The billing promised that three builders, each an anchor of a local Claude community, would compare their scenes: who is really building there, what is taking off, what is still missing and what ought to be built next.